# The compliance-tracking Skill in the Operations Plugin

Anthropic's GitHub repository anthropics/knowledge-work-plugins contains the Operations plugin, a business operations plugin designed primarily for Cowork, Anthropic's agentic desktop application, that also works in Claude Code. One of its skills is `compliance-tracking`, a set of written instructions for Claude kept in the file `operations/skills/compliance-tracking/SKILL.md`. Its stated purpose is to "help track compliance requirements, prepare for audits, and maintain regulatory readiness."

The file opens with a name and a description, and the description says when the skill applies:

```yaml
---
name: compliance-tracking
description: Track compliance requirements and audit readiness. Trigger with "compliance", "audit prep", "SOC 2", "ISO 27001", "GDPR", "regulatory requirement", or when the user needs help tracking, preparing for, or documenting compliance activities.
---
```

Six phrases are named as triggers, and the closing clause widens the scope to any request for help with tracking compliance activities, preparing for them or documenting them.

The body of the skill has three parts. A reference table comes first and covers five common frameworks: SOC 2, ISO 27001, GDPR, HIPAA and PCI DSS. Only the first three of these also appear among the trigger phrases. The second part divides compliance tracking into four components, which are the control inventory, the audit calendar, evidence management and gap analysis. The last part names what Claude should produce: compliance status dashboards, gap analyses, audit prep checklists and evidence collection plans.